Tomasz, a grant writer at a small nonprofit, now drafts proposals much more quickly with an AI assistant. His colleagues see finished documents but none of the budget reasoning he worked out along the way, and last week the program director contradicted his numbers on a call.

What Tomasz is doing is called single-player AI: each team member uses AI on their own. Claude Academy's course "Building effective human-agent teams" compares it to putting on a super suit at work. The suit makes its wearer faster at their own tasks, but information easily gets siloed from everyone else. That explains both his speed and the director's surprise.

The course's alternative is multiplayer AI, in which humans and agents work together in a shared space with shared context. Tomasz can begin with one of its reflection questions: where has AI made him faster in a way his team never sees?